**Q: I have a deck that's mostly done but needs cleanup. Do I have to copy my slides out to Claude and paste the results back in?**

No copying is needed. Claude for PowerPoint has a chat interface built into PowerPoint, so you refine the deck without leaving the app. From that chat you can ask Claude to add new slides, to edit individual sections and elements of a slide, and to transform text-heavy slides into native PowerPoint visuals and charts. A cleanup pass might involve asking for one slide that fills a gap in the argument, tightening a crowded section, sharpening a title, and converting a bullet list into a visual layout, all in the presentation you already have open.